Conversion data, meaning the percentage of users moving between stages, comes with four usage guidelines in the metrics-review skill of Anthropic's product-management plugin. Map the full funnel and measure conversion at each step. Identify the biggest drop-off points, which the skill calls the highest-leverage improvement opportunities. Segment by source, plan and user type, since different segments convert very differently. Track conversion over time to see whether it improves as the experience is iterated on.